Effort has a different default on Claude Sonnet 5.6 than on its predecessor. When Anthropic launched Claude Sonnet 5.6 (`claude-sonnet-5-6`) on December 21, 2026, the default effort level, the one that applies when a request sets none, was `medium`. Claude Sonnet 5.5 defaults to `high`. Thinking is also always on for Claude Sonnet 5.6. Developers who depend on the `high` default of Claude Sonnet 5.5 should test several effort levels on the newer model and then set one explicitly.